`diffTool` is a string global config key in Claude Code. It chooses where the diff of an `Edit` or `Write` change awaiting your approval is shown when a VS Code or JetBrains IDE is connected. The default, `"auto"`, opens the diff in the IDE's diff viewer, while `"terminal"` keeps it in the terminal. `/config` lists the key as **Diff tool** only while Claude Code is connected to a VS Code or JetBrains IDE. It belongs in `~/.claude.json`.

```json
{
  "diffTool": "terminal"
}
```